Before claude.ai can use a QuickDesign account, the account holder sees what access is being requested and answers Allow or Deny. The permissions are worded "Search Spy Brands library, view ads, look up models / costs, list your designs", covering the competitor ad library, model and cost lookups, and saved designs. This wording appears on the QuickDesign MCP OAuth consent screen during the custom connector setup.